The pre-grid mechanical prompt audit, Step 1 of a cost-reduction search for a Claude-powered app, is a lighter pass than transcript-driven cleanup. Whether it alone can recover a failing cheaper cell (a model tier and effort pairing) is untested. The one measured rescue of such a cell came from the round-3 transcript-driven cleanup. An earlier program saw audited cells score far above swap-only cells on the same eval, which hints that the audit recovers much of the gap but is suggestive rather than measured.